Getting a TypeScript project ready to talk to Claude takes three npm commands in the Claude API quickstart. The first initializes the project, the second sets `type=module`, and the third adds Anthropic's client library:

```bash
npm init -y
npm pkg set type=module
npm install @anthropic-ai/sdk
```

The program lives in `quickstart.ts` and is launched through `tsx`:

```bash
npx tsx quickstart.ts
```

The library added by the third command is the Anthropic TypeScript SDK, whose name on npm is `@anthropic-ai/sdk`.